**Will Claude Code catch mistakes in my settings and permission rules?**

*I hand-edit `.claude/settings.json` and I'm never sure I got the field names or the permission rules right. Does anything check them?*

Two checks arrived in August 2025, one for each worry. For fields, Claude Code 1.0.82 (August 16, 2025) added settings validation that prevented invalid fields in `.claude/settings.json` files. For permission rules, Claude Code 1.0.97 (August 29, 2025) extended the `/doctor` command so that it validated permission rule syntax and suggested corrections. After writing a rule you're unsure about, `/doctor` is the command to run inside Claude Code, since 1.0.97 had it propose a fix as well as check the syntax.